To tell its customers apart, an interior-design software vendor pastes each studio's name at the top of the prompt it sends to Claude. Every studio's traffic flows through one Google Cloud project, and the vendor worries that trouble from a single studio would be treated as trouble with all of them.

Enterprise Frontier Safeguards (EFS), in beta (Preview) on Claude models on Google Cloud (Google managed), uses user profiles for this. Each end customer, here a studio, has its own user profile in the vendor's Anthropic organization. The vendor sends that profile's ID on every request it makes for the studio.

Because the ID identifies the end customer, an issue with one studio can be isolated from the others while the project stays shared. Onboarding is repeated for each new studio, whereas the access and storage setup is done only once.